**Q: Claude Python SDK: how do I tell it which workspace to use? Per call or globally?**

Either works. The workspace goes in the `anthropic-workspace-id` header, which every Claude API request needs when the Developer API key is scoped to the organization. Use `extra_headers` for one request, or `default_headers` to cover all requests from a client:

```python
client = Anthropic()
message = client.messages.create(
    model="claude-opus-5-6",
    max_tokens=1024,
    messages=[{"role": "user", "content": "Hello, Claude"}],
    extra_headers={"anthropic-workspace-id": "wrkspc_01AbCdEfGhJkLmNpQrStUvWx"},
)

workspace_client = Anthropic(
    default_headers={"anthropic-workspace-id": "wrkspc_01AbCdEfGhJkLmNpQrStUvWx"},
)
```

Substitute your own workspace ID. With a key scoped to one workspace, the header can be left out.